Raj keeps an MCP server definition in a file called `server.json`. Each time he sets up Claude Code on another machine, he copies the contents onto the command line and fights with nested quotes until the shell accepts it.

Claude Code's `claude mcp add-json` command, which adds an MCP server from a JSON configuration, can take the JSON through a pipe. Raj passes `-` where the JSON would normally go:

```bash
cat server.json | claude mcp add-json <name> -
```

He substitutes his server's name for `<name>`. Two conditions apply: the command must run outside a Claude Code session, and piping requires Claude Code v2.1.327 or later. The file's contents must still conform to the MCP server configuration schema. On an earlier version, he passes the JSON as a quoted argument, `claude mcp add-json <name> '<json>'`, escaped properly for his shell.